Hannah, a history teacher, installed Claude from the Google Workspace Marketplace during lunch. Back in the lesson plan she has had open since morning, she can't find it anywhere under Extensions.

Extensions only appear in files opened after the install, so her first step is to reload the file. This applies to Claude for Google Workspace, the beta sidebar for Google Docs, Sheets, and Slides (Pro, Max, Ultra, Team, and Enterprise plans). If Claude is still missing after the reload, she should check that she is signed in to Google with the account Claude was installed for. After that, she should ask her Google Workspace admin to confirm that Claude is installed or allowlisted for her. To find the menu item quickly, she can press Alt+/ (Option+/ on Mac) and type "Claude".